Suppose a team wants its current Claude API cost per task without spending anything to find out. If it can pull usage and cost reports, it has the dollar amount, but it must still supply the number of tasks to divide by, either from the developer or from application logs. If the application has been logging `usage` objects, those token counts can be totaled per task instead. Both routes count as a baseline from history, the free option that is tried before any paid measurement.